**Q: As I recall, a litigation hold template in Anthropic's legal plugin is supposed to make recipients acknowledge the notice. Do I have that right, and what else belongs in it?**

You do. An acknowledgment requirement is one of six key elements that the `/legal-response` skill in Anthropic's Legal Productivity Plugin lists for a litigation hold (discovery hold) template. The other five are the matter name and reference number, clear preservation obligations, the scope of preservation, a prohibition on spoliation, and a contact for questions. Scope is described in four parts: date range, data types, systems and communication types. The skill's example notice contains this prohibition:

```
DO NOT delete, destroy, modify, or discard any potentially relevant materials.
```